`/install-github-app` is the Claude Code command for installing the GitHub App, and it also offers GitHub Actions workflow setup. Version 2.1.187 improved the command by making that workflow setup optional. A user can now install just the GitHub App and skip the steps for the workflow and the secret.